**Staffing a Zoom Contact Center queue with agents**

Putting agents on a queue through the Zoom Contact Center API takes a POST to `/contact_center/queues/{queueId}/agents`, the operation called `assignQueueAgents`. Checking who is assigned takes a GET to that path, called `getQueueAgents`. Changes to an individual go to `/contact_center/queues/{queueId}/agents/{userId}`: PATCH updates that queue agent under the ID `updateQueueAgent`, while DELETE unassigns the agent from the queue under the ID `deleteQueueAgent`.